**I'm new to evals. Once the Claude Cookbook summarization results are loaded, how is "pass rate" actually calculated, and what should I be looking at?**

Pass rate is the share of rows labeled PASS. In the Python notebook for "Summarization with Claude" (August 7, 2024), it is computed once per model and prompt pair, where `df` is the DataFrame of Promptfoo results and `col` is that pair's result column:

```python
pass_rate = (df[col] == "PASS").mean()
```

The notebook then gives you three views. A grouped bar chart shows pass rates by model and prompt. A seaborn box plot shows how the numeric scores are distributed. Finally, pandas' `describe()` prints summary statistics for the score columns, including count, mean, standard deviation, quartiles, minimum and maximum:

```python
summary_stats = df[[col for col in df.columns if col.endswith("_score")]].describe()
```